**Q: What does `model.speed` mean on a Managed Agents agent on Bedrock, and is fast mode available for every model?**

In the `anthropic_beta_bedrock_agent` data source of the Anthropic Terraform provider, `model.speed` reports the inference speed mode. Its available values are "standard", which is the default, and "fast". Using `fast` gives significantly faster output token generation at premium pricing. It is not available everywhere: some models do not support `fast`, and an invalid combination of model and speed is rejected at create time.